Streaming, retries and error handling are features that a developer calling the Claude API can get from a library without building them from scratch. Anthropic provides such libraries for many popular languages: Ruby, PHP, Java, Go, C#, TypeScript and Python, along with Rust in beta. These packages are the client SDKs for Claude Platform.